**Printing a timeline of a session after the fact**

*I'm new to this. My agent ran while I wasn't watching, and I'd like a simple log of what happened and when. Is there a Python call for that?*

Yes. Claude Managed Agents (beta) lets you list a session's past events. Call `client.beta.sessions.events.list` with the session ID and no filter to retrieve the full event history, then loop over `data`:

```python
events = client.beta.sessions.events.list(session.id)
for event in events.data:
    print(f"[{event.type}] {event.processed_at}")
```

Each line shows the event's `type`, a string such as `user.message` or `agent.message`, and its `processed_at` value. A stream wouldn't help here, since it delivers only the events emitted after it opens. Listing is how you read what came earlier.